Users who want to interact with Filevine directly from Claude need Claude to be able to reach the Filevine API. An MCP server supplies that access. The product that provides it is called the Filevine API Connector, which appears in the Claude marketplace under the plugin name Filevine.